**Q: One of our login options vanished from the Claude sign-in page this morning, and I'm curious whether an admin hid it. Anything in the activity log for that?**

If the option is an identity provider connection, look at the `org_idp_connection_updated` activities in the Claude Compliance API feed (`GET /v1/compliance/activities`). Find one whose `action` is `shown_at_sign_in_changed`, then read `shown_at_sign_in`. This optional boolean says whether the sign-in page offers the connection after the change: `true` means that it is offered, and `false` means that it is not. The `actor` field shows who or what made the change.

`shown_at_sign_in` is set only when `action` is `shown_at_sign_in_changed`. On an update with another action, such as `renamed`, the field has no value, which tells you nothing about whether the connection is shown.